**`agent.tool_use` and `agent.mcp_tool_use` in Claude Managed Agents**

`agent.tool_use` reports that a Claude Managed Agents agent used a built-in tool, meaning one from `agent_toolset_20260401`. `agent.mcp_tool_use` reports that it used an MCP tool. Both events carry `evaluated_permission`, whose value is `allow`, `ask` or `deny`, and both usually carry an `evaluation` field too. Each has its own result event: `agent.tool_result` holds the result from a built-in tool, and `agent.mcp_tool_result` holds the result from an MCP tool.